**Self-test: predict the result of each thinking setting**

Each item describes a Claude Messages API request that uses `thinking.type` to turn off thinking, Claude's reasoning before an answer.

**1.** A request to `claude-opus-5` needs no thinking. Which value does it send, and under what condition?

**2.** Claude Haiku 5.5 runs a turn with tools under `"disabled"`. What can the response contain?

**3.** Claude Sonnet 5.5 gets `"between_tools"` and no tools. What comes back?

**4.** Does `"between_tools"` on Claude Sonnet 5.5 rule out thinking blocks in general?

**5.** A service on Claude Haiku 5.5 moves from Amazon Bedrock to Microsoft Foundry. Does the value change?

**6.** Which value turns off thinking on Claude Sonnet 5.6?

**Answers**

1. It sends `thinking={"type": "disabled"}` at `high` effort or lower. Claude Haiku 5.5 (`claude-haiku-5-5`) has the same value and the same limit.
2. Text and tool calls, nothing else. `"disabled"` covers the whole turn.
3. Only text.
4. No. That value skips the up-front thinking alone, and progress updates still arrive as thinking blocks.
5. No. The rule is identical on the Claude API, Amazon Bedrock, Amazon Bedrock (bedrock-runtime), Claude Platform on AWS, Claude Models on Google Cloud (Anthropic managed and Google managed) and Microsoft Foundry, and the feature is stable on all of them. Claude Haiku 5.5 and Claude Opus 5 take `disabled`, Claude Sonnet 5.5 takes `between_tools`, and each is limited to `high` effort or lower.
6. None. Claude Sonnet 5.6 always thinks, so a move to it from thinking off starts at `low` effort.